**Q: I thought Dynamic Client Registration was the preferred option in MCP. What did SEP-991 change?**

SEP-991, the Model Context Protocol (MCP) proposal created 2025-07-07, shifted the preference. Its specification change added Client ID Metadata Documents, which use an HTTPS URL to JSON metadata as the client ID, as a SHOULD. It also changed Dynamic Client Registration (DCR), the just-in-time method that sends metadata to a register endpoint, to a MAY. The authors' reason was that Client ID Metadata Documents are a better default when client and server have no prior relationship. DCR was not removed by the proposal. SEP-991 has Final status and does not reflect later protocol changes, so check the current MCP specification and its changelog for authoritative requirement levels.